**Q: What does one entry in the claude-for-legal investigation log look like?**

The internal-investigation skill in Anthropic's employment-legal plugin appends each surfaced item to the matter's `log.yaml` in this shape. Note that `date_of_event` is when the event occurred, not when it was logged, the summary runs 2-5 sentences, and `quote` holds a verbatim quote only if significant.

```yaml
- entry_id: [auto-increment]
  entry_type: [interview / document / attorney-note / gap]
  date_of_event: "[date the event occurred — not when logged]"
  date_logged: "[ISO datetime]"
  source: "[witness name/role, or document filename/description]"
  source_type: [complainant / respondent / witness / document / attorney-note]
  issues: ["[which investigation issue(s) this entry relates to]"]
  significance: [high / medium / background]
  summary: "[what this entry adds to the record — 2-5 sentences]"
  quote: "[verbatim quote if significant — otherwise empty]"
  contradicts_entry: [entry_id or null]
  corroborates_entry: [entry_id or null]
  credibility_note: ""
  pull_criterion: "[which criterion triggered — for documents]"
  privilege: attorney-work-product
```

The skill warns that marking does not create privilege, so the last line reflects intended protection only.